After years in practice, Lucia is in her first term supervising a housing clinic, and she is unsure what written direction for students' AI tools should contain. The build-guide skill in the legal-clinic plugin, from Anthropic's claude-for-legal repository, offers a checklist for a practice-area guide. It asks:

- What must a student know before touching a case (ethics rules, confidentiality, their scope of authority)?
- What are the 3-5 most common student mistakes in this area, and how should the skill catch them?
- When must the student stop for supervisor sign-off?
- What is the reading level for client communications?
- Which local rules, forms or deadlines should every student know?
- When should the skill teach versus do? A default can be set and overridden per document type.

Running `/legal-clinic:build-guide`, Lucia can skip through the list or use it as the interview's table of contents.